Five points out of twenty separated two eval runs of the same Claude model and effort setting in one measured cost search, with nothing changed between them. The first, at one repeat, scored 11 of 20 and passed, and a later draw came in at 6 of 20. That setting was the search's winner. A gap of this size shows why a narrow pass cannot be trusted alone, and the model × effort cost walk answers it with the promotion rule: n >= 2 near the floor before a cell becomes the incumbent.